The FHIR Developer agent skill reaches Claude Code as a plugin named `fhir-developer`. That plugin belongs to the `healthcare` plugin marketplace, which is added from `anthropics/healthcare`. Each identifier appears in the Claude Code commands that set the skill up:

```
/plugin marketplace add anthropics/healthcare
/plugin install fhir-developer@healthcare
```

The skill gives Claude Code specialized knowledge of HL7 FHIR R4, a standard for healthcare data exchange.